**Q: Can I upload a file to the Claude API and have Claude run code with it? A colleague says the sandbox is Python only.**

Two features cover this. The Files API, launched in beta on May 22, 2025, lets you upload files and reference them in the Messages API and in the code execution tool. The code execution tool launched in beta the same day and let Claude run Python code in a secure, sandboxed environment.

Your colleague is describing that original version. On September 2, 2025, v2 of the code execution tool launched in beta and replaced the Python-only tool with Bash command execution and direct file manipulation. With v2, Claude can also write code in other languages.